**Q: I'm new to running Claude Code in the cloud. If I commit something to my repo's `.claude/settings.json`, will a cloud session pick it up?**

Yes, under one condition. A Claude Code cloud session works on a fresh clone of your repository, and it reads `.claude/settings.json`, the shared project settings file, when the session started with a single repository and no other repository has been added to it since. For those sessions, committing a setting to that file is how you apply it. Starting with several repositories, or adding one later, takes the session outside that condition. Be aware too that certain sessions load less of the file. Cloud threads in a project are one example: they apply none of its permission rules, hooks or `env` values.